A founder whose AI product works in demos but stumbles with real customers wants to read how another young company got past that stage, with engineering lessons included. Anthropic published such an account on April 8, 2026: "How Carta Healthcare gets AI to reason like a clinical abstractor." It belongs to a series that was new at the time, "How startups build with Claude," which highlights how hypergrowth organizations are transforming their industries with AI. The article shares the engineering lessons behind Lighthouse, Carta Healthcare's platform for clinical data abstraction, the work of turning patient records into data ready for clinical registries. Its argument speaks to the founder's problem: when building AI-powered systems at scale, context engineering matters as much as model capability. Context engineering means deciding what information the model is given, what is left out, and in what sequence.